**One complete section per chunk**

A report with an opening line, a Medical Research section and a Software Engineering section can be split into three pieces that match those parts. Pieces like these are the cleanest and most meaningful input for RAG (Retrieval Augmented Generation) on the Claude API. Producing them requires guarantees about formatting, which well-formatted Markdown offers and which many plain text files and PDFs lack. Splitting on headers, paragraphs and sections in this way is called structure-based chunking.